# Reference card: `prompt`, `tool_call` and `file` compared

Three events trigger Inference hooks, the Claude Enterprise feature that asks an organization's AI security server for an allow or deny verdict. They differ in timing, in the settings they need and in what the server receives.

| | `prompt` | `tool_call` | `file` (beta) |
|---|---|---|---|
| Fires | Before inference starts | When Claude's response contains tool calls, before any of them runs | Before the file is stored |
| Unit | Once for each governed inference request | One verdict for all tool calls in the response | A file that a file check covers |
| Settings | **Check prompts and tool calls** | **Validate tool calls** plus **Check prompts and tool calls** | **Check files** |

**Defaults and dependencies.** **Check prompts and tool calls** is on by default. Turning it off removes a requirement of both `prompt` and `tool_call`, so **Validate tool calls** cannot produce tool call checks alone.

**Batched tool calls.** If Claude's response holds three tool calls, the server gives a single verdict for all three, and none of them runs before it.

**Reach of file checks.** They execute on Anthropic's servers, yet they cover only some uploads on claude.ai.

**Frame contents.** A frame is what the server gets for an event.

- Prompt and tool call frames show message text, tool calls and their results, and text extracted from attachments. They never carry system prompts, raw file bytes or raw image bytes.
- A file frame carries the file's metadata and sensitivity labels. The complete file is added only if an Owner turns on **Send file content**.